**Q: VS Code says Claude Code couldn't be started because it's one build and my computer needs a different build. What is it complaining about?**

The Claude Code program being launched was built for the wrong platform. The full message reads:

```
Claude Code could not be started from <command>: it is the <system> build, and this computer needs the <build> build
```

Here `<system>` is the build you have, and `<build>` is the one your computer requires. The fix depends on your setup:

- If you set `claudeCode.claudeProcessWrapper`, point that setting at a program built for `<build>`.
- If you never set it, install the Claude Code VS Code extension package for `<build>`.

In both cases, match the build named last in the message.